Four percentiles (25th, 50th, 75th and 90th) across three measures (base, equity and total comp) make up the market picture Claude is asked to deliver in a compensation analysis. Alongside those bands, the answer should carry adjustments for location and context about the company's stage. The skill that sets this output requirement is `/comp-analysis`, found in the HR plugin in Anthropic's anthropics/knowledge-work-plugins repository.